**Welcome note for a developer taking over the screen-capture code**

You now own the part of our agent that answers `screenshot` and `zoom` calls from `computer_toolset_20260801`, the computer use toolset on the Claude API. Claude asks for an action, our application runs it, and we reply with a `tool_result` block. Here is what that reply has to get right.

Nothing downstream will fix an image that is too big. We never tell the toolset our display size, because it takes no such setting, and the API won't shrink what we send. A screenshot or zoom image beyond the model's image size limits comes back as a validation error, so check the size before you return the image.

A modest display avoids most of that work. Use 1024x768 or 1280x720 when the job is general desktop work, and 1280x800 or 1366x768 when it is a web application. Stay at or below 1920x1080, since larger displays bring performance issues. If a task forces something higher, confirm that Claude's coordinates are scaled accurately before any click is issued.

For encoding, send base64 data in PNG or JPEG format. Consider compressing the large captures, which helps performance, and include relevant metadata such as the capture's timestamp or the state of the display.

Take care if you test on a Mac with a Retina display. Its device pixel ratio is 2, meaning the captured image has twice the resolution of the logical coordinates that the screen uses. You have two fixes to choose from: shrink the screenshot by 2x before sending it, or leave the image alone and divide Claude's coordinates by two before clicking.